Priya supports the developer laptops at a logistics company. A colleague reports that a new Code session never opens on his Mac, although it worked last week before IT routed Claude Code through the company's own start-up program. She half expects Claude Desktop to skip the broken program and carry on.

In Claude Desktop on 3P, that start-up program is a corporate launcher, the program an organization uses to start Claude Code. Once the organization turns it on with `claudeCodeProcessWrapperEnabled` and names it in Claude Code's managed settings, a Code session doesn't start if Claude Desktop can't use the named launcher. Priya should therefore inspect the launcher itself: its file and value, the Claude Code version it runs, and, for SSH sessions, the checks on the host. A missing credential looks different, because the session starts and each reply fails.